**Decision guide: does Sprouts Data Intelligence match a prospecting task?**

A sales team looking through the Claude marketplace on claude.com can check Sprouts Data Intelligence against its needs with four questions.

*Is the goal to find business prospects?* The data behind this listing is Sprouts.ai's B2B (business-to-business) prospect database, a collection of potential business customers. The listing sums up its purpose in the tagline "From query to qualified lead in seconds," which is its own claim about speed and outcome.

*Is the target a person or an organization?* Either fits, because searches cover both contacts and companies.

*Can the target be described by the named criteria?* Job title, industry, location and company size are the four that the listing spells out, and it adds "and more" after them. Suppose a team wants heads of marketing at mid-sized software companies in Chicago. That request combines a job title (head of marketing), a company size (mid-sized), an industry (software) and a location (Chicago), so all four of its parts correspond to named criteria.

*How does the team want to phrase its searches?* Sprouts Data Intelligence takes natural language queries, so the request above would be written as an ordinary sentence.

A team that answers these questions favorably can then review the tools. The listing names seven of them: `sprouts_data_intelligence`, `move_to_sprouts`, `query_templates`, `query_refinement`, `search_history`, `icp_analysis` and `sprouts_user_preferences`. The listing page also carries an "Add to Claude" link, which opens in a new tab.